**Timestamp and actor fields on `FederationRule`**

`created_at`, `updated_at` and `archived_at` are the lifecycle timestamps of the `FederationRule` object that the Claude API's Update Federation Rule endpoint returns. Each has a matching actor ID field: `created_by_actor_id`, `updated_by_actor_id` and `archived_by_actor_id`. Archived rules cannot be updated, and an attempt returns 400. This excerpt from the example 200 response shows two of the pairs and the timestamp format:

```json
{
  "created_at": "2024-10-30T23:58:27.427722Z",
  "created_by_actor_id": "created_by_actor_id",
  "updated_at": "2024-10-30T23:58:27.427722Z",
  "updated_by_actor_id": "updated_by_actor_id"
}
```